**Heading into a meeting while attached to a long Managed Agents run. How do I leave without losing it?**

*I'm using `ant beta:sessions connect` and assumed I'd have to keep the window open until the agent finishes.*

You can leave whenever you like. Press Ctrl+C, or Ctrl+D when the input line is empty, and the `ant` CLI detaches your terminal. The session isn't stopped and keeps running without you.

When you're back, run `ant beta:sessions connect <session-id>` again. Reconnecting reloads the full history, including whatever happened during the meeting, and then follows the session live. If your aim is ever to halt the agent's work and not just walk away, detaching is the wrong key: Esc is the one that interrupts the running agent.